**Where to keep projects on a Mac that Claude Desktop reaches over SSH**

A project stored in Desktop, Documents, or Downloads on a macOS host sits in a folder that macOS keeps closed to SSH sessions. The exception is a host whose administrator has granted full disk access to all remote users. For Claude Desktop SSH remote sessions, which run the Claude Code engine on the host, the guidance is to place projects somewhere other than those folders whenever users reach the Mac through Remote Login.